**List Review Cases (beta Compliance API)**

List Review Cases is an endpoint of the Claude platform's beta Compliance API. A review case is a case that Anthropic sends about flagged messages. The endpoint returns the review cases of every organization that the calling API key can reach, and the default order puts the newest first. When `status` is left unset, the result holds open cases and closed cases together.

```
GET /v1/compliance/review/cases
```